A film festival builds its program booklet with Claude Managed Agents. Within one multiagent session, separate threads write synopses, check screening times and compile director biographies. The progress board has a column for each, but the webhook handler sees several thread events arrive close together and has been guessing their origin from arrival order.

A field in the event removes the guessing. On June 9, 2026, the `session.thread_*` webhook events began to include `session_thread_id`, which identified the multiagent thread that triggered the event.

The handler reads `session_thread_id` from each `session.thread_*` event and looks it up in its own table of thread IDs and board columns. An event from the biography thread then updates the biography column regardless of when it arrives. The addition applied to the `session.thread_*` family of events.